# Decision guide: acting on a skill scan result in Claude Desktop on third-party (3P)

When an administrator has enabled skill scanning, Claude Desktop checks each skill that a user saves, and from version 20.10192.0 each uploaded plugin, for signs of malice. Every scan ends as **Pass**, **Caution**, **Blocked**, or **Not reviewed**. The first two leave the skill or plugin usable. The last two keep the saved version out of use, for different reasons.

**If the result is Pass**, the skill or plugin is ready to use.

**If the result is Caution**, the item is also usable. Two situations produce this label. In one, the scan found something that could be unsafe but couldn't confirm that the item is unsafe. In the other, which applies to Claude Desktop 20.3155.0 or later, the item holds certain files that the scan can't open, such as programs.

**If the result is Blocked**, the scan finished and the saved version failed it. The user's remedy is to correct the content and upload it again, which triggers a new scan.

**If the result is Not reviewed**, the scan never reached a verdict. Look for a cause such as an error from the inference provider or a user who is over their token limit. Once that cause is resolved, there are two ways to get another scan:

* The user clicks **Retry** on the page of the skill or plugin.
* In Claude Desktop 20.12914.0 or later, the app repeats the scan unprompted when the user opens the skills or plugins list. The wait before these repeats starts at 10 minutes and grows to a day.